A request from an agent pod to `api.anthropic.com` passes through an intermediary in the Kubernetes tier of the Claude Agent SDK hosting cookbook (anthropics/claude-cookbooks). The agent's TLS session ends at that intermediary, which then encrypts the request again before it goes to Anthropic's API. Apart from DNS, this is the only outbound destination that the tier's NetworkPolicy permits for agent pods. The cookbook calls this component the egress proxy.